**`RequestOptions` as the carrier of a tracing conversation ID (Java)**

`RequestOptions` is the second argument of `client.messages().create(params, ...)` in the Anthropic Java SDK, and it carries the OpenTelemetry conversation ID for that one call. Its builder's `openTelemetry(...)` method takes an `OpenTelemetryRequestOptions` object, which holds the ID. In this example, `params` stands for the request's Messages parameters and the ID is `conv_42`:

```java
var message = client.messages().create(params, RequestOptions.builder()
    .openTelemetry(OpenTelemetryRequestOptions.builder().conversationId("conv_42").build())
    .build());
```